Under the custom-connector skill of Anthropic's Claude for Manufacturing plugin, Claude is told to state plainly what a connector will be able to reach, and to do so before the connector is created. Explaining afterward is too late, because the customer's admin decides what access to grant based on what they have been told. The skill warns that learning later that the scope was broader than expected is how a plant stops trusting the next connector request.